Whenever the finance team revises the report-formatting package that it registered for Claude, Mei registers a fresh copy and notes "v2", "v3" and so on in a spreadsheet. The spreadsheet is now out of date.

Skill versions, a beta resource in the Anthropic Python SDK, fit this job because each version is created under an existing skill. The methods live at `client.beta.skills.versions`. Mei adds a revision with `create(skill_id, **params)`, which sends POST /v1/skills/{skill_id}/versions and returns a `BetaSkillVersion`. She sees the versions of that skill with `list(skill_id, **params)`, which sends GET to the same path and returns a `SyncPageCursor[BetaSkillVersion]`.

```python
# client: Anthropic Python SDK client
new_version = client.beta.skills.versions.create(skill_id, **create_params)
versions = client.beta.skills.versions.list(skill_id, **list_params)
```

In both calls, `skill_id` is the first argument, and the request parameters follow it.